Quarter end has arrived, and a financial analyst faces days of compiling figures, hunting for odd numbers and writing up why actual results differ from what was expected. Afterward she has to explain it all to department heads with no accounting background.

Anthropic's Finance team uses Claude for each of these steps. It built custom prompts that extract key metrics from quarterly results, flag anomalies that need investigation, and draft narrative explanations of variance analysis. Anthropic says its financial analysts use Claude to automate routine reporting, generating executive summaries from complex datasets that previously required days of manual compilation. For conversations with business units, Anthropic reports that Finance uses Claude to translate technical financial concepts into clear business language, which makes the partnership more effective.